**New to Inference hooks: why does `source` have both `application` and `client`? They sound the same.**

They answer two different questions. Inference hooks send each governed request from a Claude Enterprise organization to your AI security server for an allow or deny verdict, and the `source` object says where the request came from. `application` is the Claude product. `client` is the kind of app in which that product is being used.

```json
"source": {
  "application": "claude-ai",
  "client": "web"
}
```

One product can show up with different clients. Claude Code, for example, can be used from a command-line tool or from a desktop app, so `claude-code` can arrive with `"cli"` or `"desktop"`. Both fields are advisory and unverified by Anthropic, so neither is a trust boundary.